**Drata plugin for Claude: which tools are get or lookup rather than list?**

There are three get tools and one lookup tool. The get tools are `Drata_getCompany`, `Drata_getEvidence` and `Drata_getVendor`, named for the company, evidence and vendors. The single lookup tool is `Drata_lookupUserIdentity`, the only one of the 24 tools on Drata's Claude marketplace listing with "lookup" in its name. Evidence and vendors also have list tools, `Drata_listEvidence` and `Drata_listVendors`, whereas `Drata_getCompany` is the only listed tool whose name refers to the company and `Drata_lookupUserIdentity` is the only one whose name refers to user identity.